**120 seconds asked, 600 seconds declared**

An application using async tools on the Claude Messages API declared this tool:

```json
{ "type": "wait_20261101", "name": "wait", "max_wait_seconds": 600 }
```

Claude then calls `wait` with `"input": { "timeout_seconds": 120 }`. The application leaves the call unanswered for 120 seconds at most, because the lower value wins. It answers sooner when a running call produces a result or the user writes. Had both `timeout_seconds` and `max_wait_seconds` been absent, the hold would have no time limit, and a limit of the application's own is worth considering.